Financial services, life sciences and legal are the three fields named for skill-guided Box workflows in Claude. Users can apply skills, some general-purpose and some specific to an industry, to guide those workflows and common Box tasks. The skills are used with the Box connector, the Claude marketplace integration that links Claude to an organization's content in Box.